Lena administers Claude for a company with several workspaces, and only the web team cares about Vercel deployments. Her plan is to save the Vercel token now and decide after lunch which channels should have it, assuming nothing is switched on until she picks them.

That assumption is wrong for Claude Tag. The first credential an admin adds for a service such as Vercel from the Claude's connectors tab is on in every workspace and channel as soon as it is saved. For Lena, clicking Connect would let Claude check Vercel deployment status and logs everywhere, not only in the web team's channels. Since she wants narrower reach, she should review Claude Tag's guidance on where a new connector applies before she saves. She clicks Connect in the form under Organization settings > Claude Tag > Claude's connectors only after that.